At a yacht brokerage, one agent splits listing work among helper agents for photos, specs and pricing, while a second agent works alone. Both were set up the same way after the latest upgrade. The developer plans to go back a version and wants the helpers to keep working.

On self-hosted Claude Managed Agents 0.20.0, both agents have the `multiagent` type `multiagent_20261001`. After a rollback, an older release either refuses such an agent's sessions or drops its subagents.

The remedy depends on the agent, and it's applied while 0.20.0 is still running. The listing agent has subagents, so its `multiagent` type changes to `coordinator`. The solo agent has none, so `multiagent` is removed from it instead. With both edits made, the redeploy of the old release can go ahead.